**The report for my `v1` eval variant built cleanly, so I can assume I supplied everything the claude-api skill's report builder wants, correct?**

No, a clean build doesn't show that. Non-baseline variants such as `v1` should include `change.md`, `change.patch` and before/after snapshot pairs (`<name>.before.<ext>` with `<name>.<ext>`), but leaving them out raises no error. The builder still produces a report, and its Harness Changes panel is quietly empty.

Open that panel and check it yourself. A missing rationale points to `change.md`, which explains what changed and why. An absent diff view points to `change.patch`. If there is no cumulative diff against the baseline, the snapshot pairs are what's missing from the variant directory.